Reporting is part of what the Windsor.ai for Social Media plugin offers, according to its Claude marketplace listing. The metrics it reports on include reach, views, engagement, follower growth and Reels watch time. A Claude user gets these reports through Windsor.ai, in the same plugin that publishes organic posts and manages replies.